"Why does my app show my own calls and none of my colleagues'?" asks an IT technician at a furniture wholesaler, who expected a company-wide list of Zoom meetings. His app was authorized with the scope `meeting:read`. A scope is a permission requested during OAuth authorization.

The scopes reference in the Zoom plugin for Claude, a partner-built plugin in the anthropics/knowledge-work-plugins repository, explains the result. Different Zoom OAuth types have different scopes available. User OAuth scopes carry no suffix, as in `meeting:read`, and reach only the authenticated user's data. Admin OAuth scopes end in `:admin`, as in `meeting:read:admin`, and reach data for all users in the account.

To see meeting details across the whole account through Admin OAuth, his app has to request `meeting:read:admin`.